**Q: Our app lets Claude search the web, and I'm curious how many searches it's running. Does the usage data track that, or only tokens?**

It tracks searches as well. The messages usage report in Anthropic's Admin API (`usage_report/messages`, which needs an Admin API key starting with `sk-ant-admin`) gives a web search count in each result. The number is nested: look inside the `server_tool_use` object for the field `web_search_requests`. To total it over the buckets in one response, loop through `data` and then through each bucket's `results`, as in this Python example where `response` is the parsed JSON:

```python
total_web_searches = 0
for bucket in response.get("data", []):
    for result in bucket["results"]:
        total_web_searches += result.get("server_tool_use", {}).get(
            "web_search_requests", 0
        )
```